**Q: One of my Claude Agent SDK hooks does slow work, and sometimes its return value seems to vanish. Is there a time limit, and can I raise it?**

Yes to both. Claude Code runs every hook callback with a timeout. Once a callback exceeds it, Claude Code cancels the callback and discards its output, which would explain the missing return value. Set the limit with the `timeout` field on the hook's `HookMatcher`, the object that pairs a matcher with its callbacks. The value is in seconds. This Python example raises `UserPromptSubmit` from its 30-second default to 120 seconds:

```python
from claude_agent_sdk import ClaudeAgentOptions, HookMatcher


async def slow_check(input_data, tool_use_id, context):
    # Long-running work goes here
    return {}


options = ClaudeAgentOptions(
    hooks={"UserPromptSubmit": [HookMatcher(hooks=[slow_check], timeout=120)]}
)
```